A lock held by other Claude Code processes, a read-only file, or sandbox protection can each keep an MCP server change out of `~/.claude.json`. When permissions or a sandbox are to blame, either make the file writable and redo the add or remove, or issue the command from outside the sandbox. Claude Code reports the failed write as `was not saved to` after `claude mcp add` and as `was not removed from` after `claude mcp remove`.